**What do `command` and `args` mean in a Claude Code MCP configuration?**

Seeing a field named `command` in an MCP (Model Context Protocol) server entry can suggest a link to prompt commands like `/compact`, but the two are unrelated. Together with `args`, the `command` field tells Claude Code how to start a process. The process launched from those two fields is a local stdio MCP server, which then provides Claude with tools, prompts, or resources.